After taking over from a colleague, an operations manager at a travel-booking company inherits a Claude Console organization that uses zero data retention on the Claude API. It has a dozen Workspaces and an outdated spreadsheet of which ones were switched to keep data for 30 days. He has been sending test requests to guess each one's state.

The Claude Console shows the answer directly. He goes to the **Workspaces** page at platform.claude.com/settings/workspaces, clicks the menu button to the right of the Workspace he wants to check, and selects "Data retention". The Console then shows either **Zero data retention** or **30 day retention** for that Workspace. Because retention is configured per Workspace, he repeats the check for each one he cares about. Changing the setting happens elsewhere, on the **Data retention** page at platform.claude.com/settings/privacy.